All at once, every museum using an audio-guide scripting tool loses access to Claude. Their tokens hadn't expired and nobody unlinked anything. The only change that morning was that a colleague archived a workspace nobody on the team remembered creating.

The tool relies on Linked billing in Claude Platform OAuth (a Beta Service), which gives each linked customer an OAuth access token billed to that customer. Requests made with such a token run in the workspace set as the OAuth app's default. Archiving that workspace revokes every token in it, so one action cut off all the museums together.

Before archiving any workspace, a team using per-customer tokens should check whether it is the one configured as the app's default. The same setting tells them where customer-token requests run, whichever customer the token belongs to.